**Why the session cost can be too low with a gateway alias**

A status line in Claude Desktop on third-party (3P), the organization's own line of text above the message box, can show a session cost that leaves out some usage without any warning. This happens when the session used a model ID the app can't match to a Claude model, for example an opaque gateway alias: that usage contributes zero, and the input gives the program no sign that the total is incomplete. Pricing the ID fixes the sum going forward only, since usage from before the rate was set stays uncounted. The rate goes in the `inferenceModelPricing` key.